**Porting an agent from TypeScript to C#. In the Claude tool runner I deny calls with `pushMessages`, so is `PushMessages` the equivalent?**

The names match, but the effect differs. The tool runner (beta) is the Claude SDK helper that executes your tools and returns their results in a loop. In TypeScript, pushing the assistant turn plus a `tool_result` for every call prevents execution. In the C# SDK, `runner.PushMessages(...)` doesn't stop the tool function: it runs regardless.

Move the approval gate into the tool's `Run` method. Check for approval there first, and when the user says no, return a "user declined" result without performing the action. Gating inside the tool's run function works in every SDK, so it carries across languages when you port code.